**Why can't I use Remote Control to follow my Claude Code session from another device? I've run Claude Code for a long time and it looks correctly set up. We're an Enterprise org with ZDR.**

Your setup is not what stops it. Remote Control keeps a conversation in sync across devices by storing the session transcript on Anthropic servers. Under Zero Data Retention (ZDR) for Claude Code on Claude for Enterprise, certain features that require storing prompts or completions are switched off automatically, and Remote Control is among them. The restriction lives in the backend, which means the feature stays blocked regardless of what the client displays.